# Worked example: a first session with the cwc-long-running-agents hooks

This walkthrough follows a hypothetical developer who tries the example Claude Code hooks from Anthropic's repository anthropics/cwc-long-running-agents on a project with two features to build.

**Before launch.** In her project she creates a results file, the record of which features pass. She uses the minimal example from the config's README, in which both entries start out failing. The names `feature-1` and `feature-2` are placeholders that she would replace with her own.

```json
{ "feature-1": { "passes": false }, "feature-2": { "passes": false } }
```

**Launch.** Working from the repository's `claude-code-config` directory, she runs the three installation commands in order:

```bash
cp -r .claude/ /path/to/your/project/
chmod +x /path/to/your/project/.claude/hooks/*.sh
cd /path/to/your/project && claude
```

After the copy, the `chmod +x` line makes every `.sh` file in the hooks folder executable. The last line moves into the project and starts Claude Code.

**Midway through.** She decides that the second feature should come first and writes that instruction into `./STEER.md`. The script `.claude/hooks/steer.sh` shows the content to the agent once and then clears it. If she wants to send another instruction later, she writes new content into the same file.

**Recording a result.** Changing a `passes` value to mark a test as passing is denied until evidence, such as a screenshot or console log, has been Read. That rule comes from `track-read.sh` and `verify-gate.sh`.

**End of session.** When the session finishes, `.claude/hooks/commit-on-stop.sh` makes a commit, as it does at the close of every session.